**A colleague says tunnels are only "preview" on the agents side.** *He thinks the Messages API path has already graduated because that API is so established. True?*

He's mistaken. MCP tunnels on Claude Platform have a single availability status, research preview. It applies to the Messages API and to Claude Managed Agents alike, and it applies to every model, so no combination of API and model has a different status.

That status has practical weight. These tunnels, which connect a workspace to private Model Context Protocol (MCP) servers, are provided "as-is" with no uptime, support or continuity commitment. They depend on Cloudflare, which makes no availability commitment for the underlying transport, and Anthropic may modify or discontinue them at any time.